**Q: I'm pulling a plugin's versions from the Claude Plugins API and I only care about the latest one. Do I need to page through everything and sort by date myself?**

No sorting is needed. The List Plugin Versions endpoint, `GET /v1/organizations/plugins/{plugin_id}/versions`, already orders versions newest first, and the first item of the first page is the version that the Plugin's `latest_version_id` refers to. Send the request without a `page` token, then read the first element of the `data` array. The first element of any later page is an older version. The Plugins API is limited to Claude Enterprise organizations and excludes those with HIPAA readiness enabled.